**Q: After a restart, my agent lost its in-memory list of background jobs. Can I ask the Claude Messages API which async tool calls are still outstanding?**

No. The API doesn't report which calls are running. Everything it knows about a call's state comes from the conversation that you send: a call whose first `tool_result` had `status: "running"` stays running until a final result, meaning a `tool_result` without that status, is in `messages`.

Bookkeeping for async tools is your application's job. It runs the work, keeps track of the running calls, does the waiting, and sends each result when it's ready. To see which calls are open, read your own `messages` for calls that have a running result and no final one.